**Q: Am I right that the list of domains a Zoom App can load is something I set in the Marketplace, in the app's settings?**

You are. The list is called the domain allowlist, and the Zoom Apps architecture guide in the Zoom plugin for Claude gives the path as Marketplace -> Your App -> Feature -> Zoom App -> Add Allow List.

Enter the app's domain there, plus `appssdk.zoom.us` if you use the CDN, any CDN domains for fonts, CSS or images, and any API domains the frontend calls directly. The Zoom client only loads URLs from domains on this list, and skipping the step leaves the embedded browser showing a blank panel with no error.